Snowflake integrated AI into its platform to address a bottleneck described in Anthropic's case study on the company. Extracting insights from enterprise data often requires specialized SQL expertise and complex technical workflows. Data teams may spend days writing queries for basic analytics requests, so backlogs mount and business users wait for critical insights. Snowflake's answer was natural language data exploration that helps customers maintain the security and governance standards they require.